**Both replays in my preserved-thinking self-test dropped the block. That proves the check is extra sensitive, so I can carry on, right?**

Stop here, because only the edited replay should drop anything. The `drop_block_probe.py` self-test replays its minted thinking block once with no changes, and that honest request should return `input_transformations: []`.

On models like Claude Fable 5.1, the check compares the conversation as you sent it against what the block's `signature` recorded. A drop on the unedited replay means something in the probe's path is already editing the history: a proxy, an SDK middleware, a serializer or a similar component. That is your first prefix-break finding. Record both responses in the report.